**I'm new to this. I loaded an old session with `get_session_messages()`, but I can't work out how to print just the words. How do I get plain text?**

Each item is a `SessionMessage`, and its `message` dict holds a `content` list of blocks. With the Claude Agent SDK for Python (v0.1.51 or later), keep the blocks whose type is `"text"` and join them:

```python
from claude_agent_sdk import get_session_messages

for m in get_session_messages(session_id, directory=DEMO_DIR):
    text_parts = [
        b.get("text", "")
        for b in m.message.get("content", [])
        if isinstance(b, dict) and b.get("type") == "text"
    ]
    text = " ".join(text_parts).strip()
    print(f"[{m.type:>9}] {text[:100]}")
```

`DEMO_DIR` is the session's project directory. Be aware that this extraction can produce an empty string for some messages, both user and assistant, so your display code should handle blank results.